**We archived a federation issuer last month and now it doesn't show up when I list issuers. How do I get it to appear?**

The List Federation Issuers endpoint of the Claude API hides archived issuers by default. Its optional boolean query parameter `include_archived` defaults to false, so archived issuers are excluded until you set it to true:

```bash
curl "https://api.anthropic.com/v1/organizations/federation_issuers?include_archived=true" \
    -H 'anthropic-version: 2026-10-21' \
    -H "Authorization: Bearer $ANTHROPIC_API_KEY"
```

With `include_archived=true`, archived issuers are included in the results of `GET /v1/organizations/federation_issuers`. The variable in the `Authorization` header must hold an OAuth access token with the `org:admin` scope, because Admin API keys are not accepted here.